The `.video-container` CSS in the HD video resolution guide of the Zoom plugin for Claude holds Zoom video at a 16:9 aspect ratio. The container is relatively positioned and full width, with a bottom padding of 56.25%. The `canvas` or `video` element inside it is absolutely positioned at the top left corner and fills the container's width and height.

```css
.video-container {
  position: relative;
  width: 100%;
  padding-bottom: 56.25%; /* 16:9 aspect ratio */
}

.video-container canvas,
.video-container video {
  position: absolute;
  top: 0;
  left: 0;
  width: 100%;
  height: 100%;
}
```